**How stable is connector sign-up with Claude?**

Code written today against `auth.claude.com` or the `idp_hint=claude` parameter relies on prerelease software: endpoints, parameters and behavior may be altered before the beta ends, and the feature might not suit production. Developers use it under their agreement with Anthropic, such as the Commercial Terms of Service, plus the Service Specific Terms. These conditions cover signing in with Claude as a whole, connector sign-up included, because it is classed as a Beta Service.